**Q: Our Managed Agents support agent reads customer tickets and emails while an approval call is open. Could a customer writing "approved" in a ticket cause trouble?**

It could. With async tools in Claude Managed Agents (beta, header `managed-agents-2026-04-01`), the agent calls tools from scripts. A tool's result can carry text you don't control, such as a ticket, an email, or a fetched page, and a script can pass that text to the agent. An attacker who can influence it might try to redirect the agent, which is called indirect prompt injection. While a call is open, the agent might also mistake such text for that call's result. Treat tool output as untrusted, and don't rely on the agent's reading of a result to hold back a risky step.